**How do I get a list of everyone in our Claude Enterprise org via API?**

Call `GET /v1/organizations/users` on the Admin API, which lives under `https://api.anthropic.com/v1/organizations/`. For a Claude Enterprise (claude.ai) organization, authenticate with an Enterprise Admin API key that has the `read:members` scope. A scope is a permission attached to the key. Results are ordered with the most recently added members first, so the newest joiners appear at the top.

With the Python SDK and your Admin API key in `ANTHROPIC_API_KEY`:

```python
client = anthropic.Anthropic()

users = client.organization.users.list(limit=20)

for user in users:
    print(f"{user.id}: {user.email} ({user.role})")
```

When you iterate like this, the SDK fetches further pages for you, so `limit` sets the page size rather than the total.